The Copilot Money connector lets a user of the Copilot Money personal finance app put questions to Claude and receive answers pulled from their own Copilot Money data. This works once the connector has been connected. Example questions from Copilot Money include how much the user spent on dining last month, which subscriptions renewed this week, how they are tracking against their budget, and how their net worth is trending.